Someone has to produce the server certificate that Anthropic verifies when Claude sends requests to a private Model Context Protocol (MCP) server through a Claude Enterprise tunnel. An organization can supply certificates itself. If it doesn't, the job goes to the stack's setup component, `setup`, whose scheduled runs also renew the certificate. That component relies on an interface with beta status, called the tunnel certificate API, whenever the organization hasn't brought its own certificates.